Computer use token overhead is set by the tool version you declare in a Claude API request. `computer_toolset_20260801` with its default members adds about 4,500 input tokens, covering the member tool definitions and the tool use system prompt. The earlier beta versions, `computer_20251124` and `computer_20250124`, are counted differently: they add 466–499 tokens to the system prompt and about 735 input tokens for each tool definition, a figure measured with `computer_20250124`. Those two smaller figures do not apply to the toolset.